**Q: Does my system prompt need to announce that memory exists, and is there a special memory tool to switch on?**

Neither is needed for the agent to find its memory. With Claude Managed Agents memory stores (public beta), you list the store in the session's `resources[]` array, and it is mounted into the session's container as a filesystem directory. A memory store is a set of small text documents that persists across sessions, so inside the container it simply looks like files.

The agent reads and writes that directory with its ordinary file tools. A note in the system prompt tells it that the mount is there. Your part is writing the store's `description` for the model, because the agent receives it to learn what the store contains.